`expires_in`, returned in seconds by the Workload Identity Federation (WIF) token exchange, is the number a shell script on Google Cloud has to watch when it calls the Claude API. A script that runs longer than that must refresh on a timer and repeat the exchange itself. Code built on an Anthropic SDK avoids this chore when it supplies a token provider, a function that returns a fresh Google identity token. The SDK calls the provider again and redoes the exchange before expiry. Google's identity tokens themselves last roughly 1 hour.